A quarter with `gross_profit=1238100000` and `revenue=3810000000` has a gross margin of 32.5%, because gross margin is gross_profit divided by revenue. Operating margin follows the same pattern with operating_income as the numerator. Year-over-year revenue growth subtracts the year-ago quarter's revenue from the current quarter's and divides by the year-ago figure, so 3810000000 against 3486000000 gives +9.3%. These sample figures, for ticker D in Q3 2025, and the formulas behind them come from Phase 6 of the `earnings-preview-single` skill in the S&P Global plugin.